`usage.iterations` entries in a server-side fallback response (the Claude API beta that retries refused requests on another model) carry `type`, `model`, `input_tokens`, `output_tokens`, `cache_read_input_tokens` and `cache_creation_input_tokens`. Below, `claude-fable-5` declined and `FALLBACK_MODEL_ID` stands for the model that answered. The top-level counts equal those of the `fallback_message` entry.

```json
{
  "usage": {
    "input_tokens": 412,
    "output_tokens": 264,
    "iterations": [
      {
        "type": "message",
        "model": "claude-fable-5",
        "input_tokens": 535,
        "output_tokens": 0,
        "cache_read_input_tokens": 0,
        "cache_creation_input_tokens": 0
      },
      {
        "type": "fallback_message",
        "model": "FALLBACK_MODEL_ID",
        "input_tokens": 412,
        "output_tokens": 264,
        "cache_read_input_tokens": 0,
        "cache_creation_input_tokens": 0
      }
    ]
  }
}
```